Adding the Intercom chat widget to an app with secure JWT-based identity verification (JWT means JSON Web Token) is one of the tasks covered by the Intercom plugin for Claude Code. The plugin's listing states that code is generated for both the backend and the frontend, and it describes that code as production-ready. The skill responsible for producing it is Install Messenger.